An unlink cuts off an app's access for one user in the beta for signing in with Claude, which makes it the response to a case such as a leaked token. It ends the sign-in connection, the lasting link between the app and that user's Claude account. The tokens stop on different schedules: the refresh token stops working at once, the access token stops within a few minutes, and the ID token stays valid until it expires, 10 minutes after issue. The unlink can't be undone.